Grouping by a project tag, as in `group_by[]=tags.claude_project[cost_code]`, can stand in for a filter in the Usage and Cost Analytics API. The report returns one row for each value of the tag, and the caller uses the rows for the value it wants, so that value stays out of the URL and request logs. Two conditions come with the approach: the request has to fit the limits on grouping by project tag, and the key, `cost_code` here, still goes in the URL. Project tag reporting is in beta (`analytics-usage-cost-2026-08-24`).